The default assumptions probe, third in the Outsider Test exercise from Claude Academy's AI Capabilities and Limitations course, checks whether an AI model falls back on an outsider's view of your field. Choose an assumption outsiders often get wrong, then ask a question that would expose it without naming the assumption directly. If your field's standard customer differs from what most people expect, for example, ask the model to describe the typical customer and note what it treats as normal.